`urls` in a workload authorization grant entry (beta, per-agent OAuth tokens in self-hosted Claude Managed Agents) does not limit where the server sends MCP requests. Anyone who can save an agent or start a session can direct them to any path on allowed hosts and ports. Never allow a port where a service trusts requests from your network. Before allowing hosts, have the authorization server's owner and the MCP server's owner both confirm that no port needed for grants has such a service. Stop if either can't.